Seeing whether a modified Claude Code hook works takes more than saving the file, since a running session keeps the hooks it started with. After editing the hook configuration or scripts, the developer leaves the session and launches a new one with `claude` or `cc`, which loads the new configuration. Testing then happens under `claude --debug`. That sequence is the procedure for testing hook changes in the plugin-dev hook-development skill.